A session with no `gh` command on a Claude Code self-hosted runner (public beta, Team and Enterprise plans) can trace back to the session environment. Where the image omits the GitHub CLI and the runner uses Anthropic-managed git, Claude Code v2.1.287 or later can supply a built-in `gh` for GitHub REST API calls. It withholds that tool whenever the session environment sets `CLAUDE_CODE_DISABLE_NONESSENTIAL_TRAFFIC`.